# Two routers compared: why one team's per-model prompts passed and the other's failed

Two teams give each Claude model its own fixed `system` prompt within a single Claude API conversation. Both replay `thinking` blocks, which are subject to the prefix check: a test that the conversation before the block, including `system` and `tools`, still matches what the block's signature recorded.

**Team A** starts on Claude Opus 5 and moves to another model. Its per-model prompts pass, because blocks without a conversation record give the check nothing to compare, which was observed with Opus 5. A second case also passes: blocks that the current model cannot read are never prefix-checked.

**Team B** pairs Claude Sonnet 5.5 with Claude Opus 5.5 and gets errors. Its results match observations on the Claude API from 2026-12-16 in `"error"` mode:

| Route | Where the 400 came | Failing block |
|---|---|---|
| Sonnet 5.5 to Opus 5.5 | the switch | Sonnet 5.5's |
| Opus 5.5 to Sonnet 5.5 and back | the return | Sonnet 5.5's |

In `"drop_block"` mode, only the other model's blocks are dropped.

**The rule behind both outcomes.** A per-model prompt or tool set breaks whenever a model that runs the prefix check reads blocks from another model that runs it. Such a pair needs identical `system` and `tools`. Any other model in the route can keep its own, provided they stay the same across its turns.

**Team B's repair.** It shares one prompt and one tool set, and appends model-specific instructions as a `role: "system"` message stating that they replace the last model's. Sonnet 5.5 can ignore such messages inside a tool loop, so for a route that switches there, both models' instructions go into the shared `system`, each labeled.